A freelance developer is quoting three jobs at once: a parts-catalogue parser on AWS, a survey tagger on Google Cloud and a helpdesk router on Microsoft's platform. Each needs Claude's replies in a fixed, parseable shape, and she prefers not to base a quote on a feature that might still be in preview somewhere.

Structured outputs, which make Claude's responses follow a schema, have stable status on every supported platform:

- Claude API
- Claude Platform on AWS
- Amazon Bedrock
- Amazon Bedrock (bedrock-runtime)
- Claude Models on Google Cloud (Anthropic managed)
- Claude Models on Google Cloud (Google managed)
- Microsoft Foundry

All three jobs are therefore covered, whichever listed AWS or Google Cloud option the client uses. In each project she describes the fields as a schema and requests JSON outputs with a model that supports the feature.